One growing string holds all the live text in a hiking-route planner, and pieces that belong to different parts of a reply end up in the same paragraph. The app reads previews from Claude Managed Agents event deltas (beta) and appends every fragment to that single variable.

Each `event_delta` carries two coordinates. `event_id` names the message it extends, and `delta.index` names the content block inside that message. The accumulator is therefore keyed by the pair `(event_id, delta.index)`. The first delta for an index creates the entry, and later ones append `delta.content.text` to it. In Python, with the event parsed from JSON into a dictionary:

```python
previews = {}

def on_delta(event):
    key = (event["event_id"], event["delta"]["index"])
    previews[key] = previews.get(key, "") + event["delta"]["content"]["text"]
```

This map is temporary. When the buffered `agent.message` with that `id` arrives, its content replaces those entries.